# Practice Set: Predict What a Claude API Domain Filter Matches

Web search and web fetch are server tools, which Anthropic runs on Claude's behalf. Each takes `allowed_domains` or `blocked_domains` on its tool object to control where Claude can go. Use this definition for exercises 1 to 3:

```json
{
  "type": "web_search_20250305",
  "name": "web_search",
  "allowed_domains": ["example.com/blog", "docs.python.org"]
}
```

**Exercises**

1. Does `example.com/blog/post-1` pass the filter?
2. Does a page on `python.org` pass?
3. The same list is copied to a web fetch tool. Can Claude fetch `example.com/blog/post-1`?
4. You want `example.com` and all of its subdomains. Is `*.example.com` the right entry?
5. Is `example.com/*/articles` a valid entry?
6. Can you add `blocked_domains` to this request as well?
7. Should an entry read `https://example.com`?

**Answers**

1. Yes. Web search supports subpaths, and an entry matches whatever follows its path.
2. No. Naming a particular subdomain limits results to that subdomain, so neither the parent domain nor sibling subdomains qualify.
3. No. Web fetch compares domains only, so an entry containing a path never matches a URL it fetches.
4. No. A `*` cannot appear in the domain itself, which also rules out `ex*.com`. Malformed domains fail at request time with a 400 `invalid_request_error`. Plain `example.com` already covers subdomains such as `docs.example.com`.
5. Yes. Wildcards are permitted in the path, as in `example.com/*`.
6. No. A request uses one list or the other, never both.
7. No. Drop the HTTP or HTTPS scheme and write `example.com`.